**Q: Where do I configure PR Steward: per PR, per user, or per repo?**

All three scopes exist for PR Steward, the Claude agent that works on GitHub pull requests.

1. **One pull request that you opened:** post a comment on it that starts with `@claude` and says what you want:

```text
@claude only fix the lint failures. I'm still working on the tests.
```

2. **Every pull request that you open:** use your settings on claude.ai, where you can turn PR Steward off or limit it, choose what it works on, or enter instructions.
3. **Everyone's pull requests in a repository:** save a file in that repository at `.claude/skills/steward/SKILL.md`.